`claude --worktree <name>` starts Claude Code in a git worktree, which is a separate checkout on its own branch.

```bash
claude --worktree feature-auth
```

Running the command again in a second terminal with a different name starts an isolated parallel session, and the edits from the two sessions don't collide. A worktree is created from an existing commit, so the repository must have at least one commit before you use the flag.